An appliance-repair helper loads a long service manual at the start of every chat with Claude Opus 5.5 and counts on prompt caching to reuse it. Once the fault is diagnosed, the technician only asks for part names, and the developer wants Claude to work less hard without losing the cached manual.

Per-message effort (beta, header `mid-conversation-output-config-2026-07-01`) handles this. A cache hit needs the cached prefix, meaning the opening portion of the request, to match. The new level rides in a `system` message added to `messages` after what was already sent:

```json
{"role": "system", "content": [], "output_config": {"effort": "low"}}
```

The manual, the earlier turns and the top-level effort value all stay as they were, which is why the prefix still matches. Changing the top-level value can invalidate all or part of the cache.